**Claude Tag on call: what Claude does and what people do**

Anthropic describes Claude Tag as "Claude in Slack as a teammate, with people approving every action." The incident demo described for its webinar "Claude Tag on-call: A new teammate in your incident channel" shows how work divides between Claude and the humans in the Slack channel.

**Claude's side.** In the demo, Claude starts when an alert fires in the channel, without anyone typing a prompt. It reads logs, repos and runbooks, and it posts a first read naming the likely causes. From there it drafts the fix in the form of a pull request, which is a proposed change to code. When a responder joins late, Claude supplies the briefing, and it also has a draft postmortem, the written review of the incident, waiting.

**The people's side.** Approval stays with humans for every action. The pull request is the clearest case: Claude drafts it, and a person merges it.

**How the two fit.** Acting unprompted and acting under approval are separate matters in this account. According to the webinar description, a short instruction is what makes Claude act on its own when the alert lands, so no one has to type a request for the investigation to begin. That unprompted start sits alongside the rule that people approve every action.